**Decision Guide: Does the Kepler Plugin for Claude Fit Your Work?**

Four questions help compare a task with what the Claude marketplace listing says about Kepler, a financial research plugin.

**Is your role among the intended users?** Kepler is built for financial analysts. Asset managers, equity researchers and buy-side analysts are the examples that the listing names, introduced with "such as," so the list is illustrative.

**How exact must the numbers be?** The listing aims the plugin at workflows where, in its words, "probably right" isn't good enough. The answers that Kepler gives are backed by citations.

**Is the subject covered?** Kepler answers questions about public company financials. Its material comes from SEC filings, earnings transcripts and market data. The listing does not mention private companies or other kinds of material.

**Does your question resemble the listed example?** One sample prompt is "compare AAPL and MSFT gross margins over the last 4 quarters." It sets two tickers side by side on a single measure across a stated period.

A reader who wants to know what the plugin makes available to Claude can check its tool list, which has nine entries: `run_financial_research`, `lookup_company`, `continue_research`, `continue_waiting`, `is_run_done`, `get_run_result`, `get_workbook_data`, `list_recent_runs` and `cancel_run`.